Better accuracy and more efficient use of tokens were the two goals Anthropic named when it updated its web search and web fetch tools on February 17, 2026. The method was to let Claude write code and run it natively during a search, so that results are filtered first and only then enter the context window. The updated tools arrived alongside two models, Claude Opus 4.6 and Sonnet 4.6, and Anthropic calls the technique dynamic filtering.